Dispatchers at a towing company won't stare at a spinner for long. The developer of their C# console races each Claude call against a home-made timer task and wants to delete that plumbing.

The Anthropic C# SDK has a `Timeout` option that takes a `TimeSpan`. Left unset, non-streaming requests time out after 10 minutes, or sooner (down to 30 seconds) when `MaxTokens` is below 20,000. Setting it on the client chooses a custom limit:

```csharp
using System;
using Anthropic;

AnthropicClient client = new() { Timeout = TimeSpan.FromSeconds(42) };
```

For a limit on one call only, `WithOptions` overrides the value without affecting the original client (`parameters` is a `MessageCreateParams`):

```csharp
var message = await client
    .WithOptions(options =>
        options with { Timeout = TimeSpan.FromSeconds(42) }
    )
    .Messages.Create(parameters);
```

Timeouts are among the errors that the SDK retries, up to two times by default.